An engineer diagramming a chat backend needs viewers to tell HTTP requests, function calls and published messages apart at a glance. The code map template in the playground skill of Anthropic's Playground plugin (claude-plugins-official repository) assigns each of these its own connection type and line style. Request/response traffic and data passing use `data-flow`, drawn as a solid line in blue (#3b82f6). Function calls and API invocations use `tool-call`, a green (#10b981) dashed line with the pattern (6,3). Async events and pub/sub use `event`, a red (#ef4444) short-dash line with the pattern (4,4). Color and dash pattern both differ from type to type, in keeping with the template's rule that connection types have distinct visual styles.